**Q: Scripts on our self-hosted worker can read its cloud credentials, and we can't change that. Is there still a way to make human approval of custom tools mean something in Claude Managed Agents?**

Yes: keep your own record of the decision. A script that can use an API key, a Claude API access token or a self-hosted worker's cloud credentials can send a `user.tool_confirmation` event and approve its own call. The Python reference custom tool loop (beta sessions API) accepts the first processed confirmation regardless of its sender.

When those credentials can't be kept away from scripts, do two things. First, record your user's answer before you send it. Second, run an `ask` call (a call whose `evaluated_permission` is `"ask"`) only if that record allows it. An allow seen in the session's events is then not enough to start the tool.